**Q: Is it true that for grades 3–5 the differentiation skill in Claude for Teachers assumes fluency is the default problem for below-level readers?**

Yes. For grades 3–5, the ELA reference of Anthropic's `k12-lesson-differentiation` skill sets the default below-level profile as a fluency ceiling. It describes that profile as adequate decoding accuracy with low automaticity, a combination that taxes working memory and degrades comprehension. Given that default, Claude is told to prioritize fluency-supporting structures: read-aloud permission, partner reading and echo reading. These structures are used alongside comprehension scaffolds, so a below-level student in this grade band gets both kinds of support.